**Q: We log the exit reason from our post-session hook, and the totals never match Prometheus. The hook says interrupted where the metric says completed. Which is wrong?**

Neither is wrong, because they classify clean handoffs differently. In a Claude Code self-hosted environment (public beta, Team and Enterprise plans), the `post-session` hook receives the variable `CLAUDE_RUNNER_EXIT_REASON`, which reports these four events as `interrupted`:

- a release of the session
- a startup timeout
- a server deassign
- an archive or delete that the runner's poll noticed first

The runner's session lifecycle counters record the same events as `completed` and add them to `sessions_completed_total`, since the slot was handed back cleanly. If you reconcile hook receipts directly against `sessions_completed_total`, you undercount completions, so account for those four cases when you compare the two.